**Binder Gauntlet: hardware for a first run**

Binder Gauntlet, Anthropic's `binder-gauntlet` skill for designing de novo miniprotein binders, specifies the machine for a first run. It has to be able to run Claude Code, and it needs one modern data-centre GPU with at least 40 GB of memory, about 8 to 24 CPU cores, and 100 GB of disk. The disk space holds model weights and intermediate files. The guide allows smaller GPU cards, noting that they work with smaller batches but take longer.